Once an AI system has produced something, such as a draft for a lesson, the person who asked for it needs to judge the result with a critical eye. The 4D Framework for AI Fluency calls this critical evaluation of what AI produces Discernment. Claude Academy's AI Fluency for K-12 Educators course places it in the Description-Discernment loop, the half of the framework that deals with daily interactions.